"The velocity is there, but the feedback loop isn't keeping up." Zain Lakhani, Pendo's Chief AI Officer, used those words for a problem he sees in software teams. By his account, product managers who have started coding and developers with AI coding tools push out code so quickly that much of it skips the user acceptance testing it once got. The remedy he described lets teams keep going fast, observes user response, and tries to optimize within minutes of shipping. Pendo's answer to the problem is its product Novus.